To control which addresses a tunnel proxy may dial for upstream MCP servers, you give it a list of CIDR blocks, one per YAML list item. A local test setup for MCP tunnels on Claude Platform, in research preview, might keep the three private ranges and add loopback, `127.0.0.0/8`, which isn't intended for use beyond such testing. The list goes under `upstream:` and then `allowed_ips:` in `config/mcp-proxy.yaml`:

```yaml
upstream:
  allowed_ips:
    - 10.0.0.0/8
    - 172.16.0.0/12
    - 192.168.0.0/16
    - 127.0.0.0/8       # loopback, for local testing only
```